After a successful demo, a hearing where managers watched Claude sort sample tickets from a command line, the intern at a freight-tracking startup hopes to skip further engineering. His reasoning is that if he picks the simpler of the two integration styles, the script can stay exactly as it is.

Neither style allows that. A Claude ticket routing script needs to be wrapped in a service under both approaches.

In the push-based approach, the support ticket system sends a webhook event to the routing service, which classifies the intent with Claude and routes the ticket. In the pull-based approach, the code fetches the latest tickets on a schedule and routes them when it pulls. Pull is easier to implement, but the service wrapper is still required. He can plan that work now, then choose push or pull based on the APIs of the startup's ticketing system.